# A pairing session: getting the Cloud Storage Terraform file to apply

Priya and Tomás are setting up customer-owned storage for Enterprise Frontier Safeguards (beta). They run `customer-bucket-setup-gcs.tf`, the Terraform file from the Claude Console that creates the Google Cloud Storage bucket, its key, and Anthropic's grants.

**Tomás:** Google Cloud refused the bucket. The project is brand new.

**Priya:** In a new project, a refused bucket or grant means we wait 10 minutes and apply again.

**Tomás:** Suppose it refuses a grant to an Anthropic account, or to Cloud Storage?

**Priya:** Then we allow those accounts before reapplying. If an organization policy rejects the key or the bucket, we check our other policies first. For a failure with no specific fix, we rerun the apply from this folder with unchanged values.

**Tomás:** I retyped the command, and now it prints "Instance cannot be destroyed."

**Priya:** Pass the first apply's values. The same goes for "organization_id differs from the value that Terraform's state keeps". There's one exception: if that first `organization_id` was wrong, we change nothing and contact our Anthropic account team.

**Tomás:** Now the plan says a grant "is tainted, so must be replaced."

**Priya:** Don't apply it. Is the grant in Google Cloud?

```bash
# grant is in Google Cloud
terraform untaint <address>

# grant is not in Google Cloud; apply again afterward
terraform state rm <address>
```

**Tomás:** It's there, so `untaint`. What about activation through the Admin API?

**Priya:** A failed check gives a 400 with `error.details.error_code` of `storage_verification_failed`. We follow each `message` under `error.details.failed_checks`, wait 10 minutes if we applied again, and resend. If a message tells us to create new External Storage, which is Anthropic's record of the bucket, we activate that new record.